**A long category list and values that aren't on it**

A product-tagging tool offers a very long list of categories, and some Claude API tool calls name a category that isn't listed. The length of the list may itself be responsible, although the absence of strict mode can also explain it. Cutting the list down is one remedy. The alternative is to demonstrate valid selections through `input_examples`. The schema feature at issue is the parameter's enum, and the suspected cause is that it has grown too large.